A sports league's admin console crashes on certain rows of its "who gets this plugin" column, and the failing rows are all tools that coaches built for themselves. The Claude Enterprise Plugins API explains the pattern through the plugin's `owner` field. It is `{"type": "organization"}` for an organization-owned plugin, or `{"type": "user", "user_id": "user_..."}` for one in a member's personal marketplace. Only organization-owned plugins fill the two installation fields. There, `organization_installation_preference` holds the organization-wide installation value, such as `not_available` or `required`, and `organization_installation_preference_inherited` says whether that value comes from the marketplace's default. For member-owned plugins both are `null`. The console should check `owner.type` first and render the column only for `organization`. For a member's plugin, `GET /v1/organizations/plugins/{plugin_id}/shares` shows who it was shared with.